No path and no file text appear in the telemetry rows that Claude Code records about `AGENTS.md` handling; the rows carry only counts and values from closed sets, such as the configured mode. They exist only where the telemetry plugin does, since `$.telemetry.log` belongs to that plugin. Without it in place, the logging calls vanish, leaving no trace and altering no other behaviour. The plugin sending these rows is the built-in agents-md mod.